# Code review: regex entries in a Claude Code marketplace allowlist

A pull request adds this to `managed-settings.json`. `strictKnownMarketplaces` is Claude Code's managed-only allowlist of plugin marketplace sources, and the author wants to permit an internal git server and a folder of local marketplaces.

```json
{
  "strictKnownMarketplaces": [
    { "source": "hostPattern", "hostPattern": "git\\.example\\.com" }
  ]
}
```

**Comment 1: anchor the pattern.** Using `hostPattern` to cover a whole GitHub Enterprise or GitLab server without naming each repository is the right choice. The regex is matched anywhere in the host, though, so any longer hostname containing this text also passes. Add `^` and `$`.

**Comment 2: the local folder is not covered.** `file` and `directory` sources have no host and never match a `hostPattern`. Add a `pathPattern` entry, which is tested against their `path`. It matches anywhere too, so start it with `^`.

**Comment 3: check how teams write their git addresses.** Claude Code reads the hostname from URLs with a scheme such as `https://` or `ssh://`, and reads the part between `@` and `:` from an SSH address like `git@git.example.com:tools/plugins.git`. Any other schemeless form has no host, so no allowlist `hostPattern` matches it. Versions before v2.1.234 also matched some forms that git doesn't treat as SSH addresses. A `hostPattern` in `blockedMarketplaces`, the blocklist, takes a host from a wider set of forms and can still match such an address.

**Comment 4: GitHub sources.** A `github` source is matched against `github.com`, so this pattern leaves those out.

Revised version:

```json
{
  "strictKnownMarketplaces": [
    { "source": "hostPattern", "hostPattern": "^git\\.example\\.com$" },
    { "source": "pathPattern", "pathPattern": "^/opt/approved/" }
  ]
}
```